**A transcript with system reminders gets a 400**

An agent on Claude Mythos 5.1 keeps `role: "system"` messages in its history, and the Claude API refuses one of its thinking blocks. Here all thinking has to be taken out before resending. The same holds when two same-role messages sit back to back. With neither feature present, removing thinking from the refused block onward is enough. The agent then saves what it removed, so the refused blocks do not reappear on the next turn. This procedure under preserved thinking is called strip-and-retry.